Server-side secret storage is the only place where a Zoom webhook secret should be kept. That advice comes from the notes in the webhooks environment-variable reference of the partner-built Zoom plugin for Claude, part of the anthropics/knowledge-work-plugins repository. It applies to the Secret Token from Zoom Marketplace's Event Subscriptions, which the reference names `ZOOM_WEBHOOK_SECRET`.